Who can register an app for signing in with Claude (beta), and where? The person needs the Admin role, and the place is neither claude.ai nor a cloud platform that offers Claude. If a cloud platform is your sole route to Claude, set up an additional organization just for the app. What you need in every case is a Claude Console organization on `api.anthropic.com`, the first-party Claude API.